Model fallback is the feature through which your server requests a fallback model on your behalf in self-hosted Claude Managed Agents. A fallback model is one that can take over a request after a refusal, meaning a decline by a safety classifier. In Claude Managed Agents a refusal ends the turn and idles the session, which the `session.status_idle` event reports. The condition to remember is the deployment type: this server-made request is an option of the self-hosted setup.